**The schema compilation code on a 429**

When a Claude API 429 has the error code `schema_compilation_rate_limit_exceeded`, the cause is structured outputs. Compiling JSON output schemas takes time, your organization gets a share of that time, and the share has been used up. There are two ways forward: try again later, or reduce how many different schemas you send.